A teacher who has named no design system, and has none marked as the default, should not be asked to choose one when Claude builds the Design canvas for a differentiated lesson. Where a default is marked or the teacher does name a system, Claude is to use it. The rule appears in `rendering/claude-artifact.md`, a file of the `k12-lesson-differentiation` skill in Anthropic's k12-teacher-skills repository.